Three random strings and one derived value come first when a Python back end prepares to push authorization values to `auth.claude.com` in the Sign in with Claude beta:

```python
import secrets
from authlib.oauth2.rfc7636 import create_s256_code_challenge

code_verifier = secrets.token_urlsafe(64)
code_challenge = create_s256_code_challenge(code_verifier)
state = secrets.token_urlsafe(32)
nonce = secrets.token_urlsafe(32)
```

The argument is 64 for the verifier and 32 for each of the other two strings. Of the verifier and challenge, only the challenge, which authlib computes, appears in the pushed request, and the verifier remains on the back end. This arrangement is PKCE, and the request names its method as `S256` in `code_challenge_method`.